A developer on a sales-call notes product runs a Python service and also pokes at the Claude API with cURL while debugging. Both should act as the account that sends requests billed to customers, and he wonders whether one credential setup serves both.

In Linked billing, in beta on the Claude API, that account is the developer's operator service account, and the two kinds of caller use different values. SDK and CLI code reads the service account's federation settings from environment variables. One of them is `ANTHROPIC_IDENTITY_TOKEN_FILE`, which names the file that holds the federation JWT. With those set, the Python client is built with no arguments:

```python
client = anthropic.Anthropic()
```

cURL requests to the Claude API take the service account's access token, held in `ANTHROPIC_AUTH_TOKEN`. He sets that variable only in the shell where cURL runs.